# Troubleshooting: checking the skill listing from the TypeScript Agent SDK

Claude Code sends a listing of skills as part of a session's context. In the TypeScript Agent SDK (`@anthropic-ai/claude-agent-sdk`), the optional `skills` object in the `getContextUsage()` response describes that listing.

**Symptom: a skill may be missing from the listing.** Compare `skills.totalSkills` with `skills.includedSkills`. The comparison shows whether every discovered skill made it in. The names in `skills.skillFrontmatter` identify the skills that were included.

```typescript
// q is the Query object that query() returned
const { skills } = await q.getContextUsage();
if (skills && skills.includedSkills < skills.totalSkills) {
  console.log(`Listed ${skills.includedSkills} of ${skills.totalSkills} skills`);
  for (const s of skills.skillFrontmatter) {
    console.log(s.name, s.tokens, s.pluginId, s.path);
  }
}
```

**Symptom: a skill's token count looks too small.** `skillFrontmatter` divides the listing's tokens among the included skills. Each count measures the listing entry in the form Claude Code actually sends, and that entry can be shorter than the skill's full frontmatter. A count below the size of the complete frontmatter is therefore not a sign of a counting error.

**Symptom: `pluginId` or `path` prints as `undefined`.** Check the SDK version first. These two fields on `skills.skillFrontmatter` and `agents` entries require Agent SDK v0.3.304 or later. The same minimum applies to `categories[].id` and to `mcpInstructions`, the array of `{ serverName, tokens }` entries. On a supported version, `pluginId` is absent for an entry that doesn't come from a plugin. `path` is absent when no file defines the entry, as with a skill built into Claude Code.